**Q: Cowork "Skip" mode: does it still stop for dangerous stuff?**

It doesn't. **Skip** is the picker label for **Skip all approvals** in Claude Cowork, and in that approval mode Claude never pauses, even for unsafe actions. The mode extends to your connectors too: a connector tool you've set to **Needs approval** runs without asking you.

Skip all approvals can put your data at risk, so read Anthropic's "Use Cowork safely" guidance before you select it. If you want Claude to work independently but still check in when something looks unsafe, pick Automatically approve (labeled Auto) instead. Members of Team and Enterprise plans only see Skip all approvals after an admin has allowed it.